**Why Claude Code does not work for these exercises**

A developer who already uses Claude Code may want to do Anthropic's agent-building exercises there instead of working with the SDK directly. That route is not available for the Agent SDK workshop. What the exercises teach is the Python API of the Claude Agent SDK, including the `@tool` decorator for defining tools and `AgentDefinition` for defining sub-agents, so the work has to happen in the SDK directly. The workshop with this requirement is published on GitHub as anthropics/agent-sdk-workshop.